In late May, a merchandise planner at an outdoor retailer doubts a tent forecast built from spring sales. The `forecasting` skill in the StockPilot workshop (Code with Claude 2026, W5) includes a seasonal calendar for sanity-checking numbers:

- Mar–May: footwear, packs, rain shells and trekking poles lift 1.3–1.6× over baseline.
- Jun–Aug: tents, sleeping, stoves and water filtration lift 1.5–2.0×, the peak quarter.
- Sep–Oct: insulated apparel, optics and headlamps lift, while tents and footwear taper.
- Nov–Dec: giftable price points and the heaviest promos, so promo flags need confirming.
- Jan–Feb: lowest volume, good for cycle counts.

A rolling mean lags a seasonal turn. When the horizon crosses a boundary, as the planner's does into June, the skill says to lean on Path B, the forecaster subagent, and to mention the season.